**Q: We set `forceLoginGatewayUrl` to an Anthropic-operated gateway. If Claude Desktop's Code tab applies managed settings in that setup, I take it the gateway has to be reachable at startup?**

A: Yes, the gateway must be reachable at start. The behavior comes from Claude Code 2.1.300, which changed Claude Desktop's Code tab to apply managed settings when `forceLoginGatewayUrl` names a gateway meeting two conditions. The gateway has to be operated by Anthropic, and it has to serve the session's hostname. You've confirmed the first, so also check that the gateway you named is the one serving the hostname your session uses.